**Hiding generated files or older changes in the diff panel by shortcut**

Suppose you want one key that hides test and generated files in Claude Code's fullscreen diff panel. That takes two steps. First turn off the `cc-plugin-diff` mod in `/plugin`, so that `/diff` brings up the earlier panel, the only one this action reaches. Then assign a key in `~/.claude/keybindings.json`, because the action, `app:toggleDiffNoiseFilter`, ships unbound.

```json
{
  "bindings": [
    { "context": "Global", "bindings": { "ctrl+y": "app:toggleDiffNoiseFilter" } }
  ]
}
```

Both steps are also needed for folding pre-session changes (`app:toggleDiffPreSession`) and for opening or closing the panel (`app:toggleReplTab`).